The growth-pulse skill's thresholds file, part of Anthropic's small-business plugin, includes a warning about marketing budgets in its campaign return view. It states that a rising cost per lead alongside rising spend means the channel is saturating. More budget will not fix this, the file says, and recommending more budget there is "the most common way this pulse gives bad advice", the pulse being the report the skill produces.